Availability of fast mode splits the five Claude platforms three to two. The first-party Claude API, Google Cloud Vertex AI and Microsoft Foundry have it; Claude Platform on AWS and Amazon Bedrock do not. Claude Opus 5.6 lacks fast mode unless Anthropic's Fast Mode docs page lists it. Vertex AI restricts the feature to Claude Fable 5.2 and Claude Mythos 5.2, with Claude Opus 5.6 added only if that page lists it for Vertex AI.